`client.messages.stream()` streams a response on `AnthropicGoogleCloud`, the Anthropic Python SDK client for Claude Models on Google Cloud (Anthropic managed). It is opened in a `with` block and takes `model`, `max_tokens` and `messages`. Iterating over `stream.text_stream` yields the reply text, which the loop prints with `end=""` and `flush=True`:

```python
from anthropic import AnthropicGoogleCloud

client = AnthropicGoogleCloud(
    project="your-gcp-project", location="us-central1", workspace_id="wrkspc_..."
)

with client.messages.stream(
    model="claude-haiku-5-5",
    max_tokens=1024,
    messages=[{"role": "user", "content": "Hello!"}],
) as stream:
    for text in stream.text_stream:
        print(text, end="", flush=True)
```